Making a small team feel safe enough to experiment with AI and rework its process takes backing from the top, in DoorDash's practice. Each chartered workstream gets a sponsor at the executive VP level, so the team has leadership's support for what it needs to do to get unblocked. The sponsor may be an executive from engineering or an adjacent function, or co-founder Andy Fang himself, who described the arrangement to Claude Code creator Boris Cherny in their Office Hours interview.